**Tool use with the Messages API**

"Tool use with the Messages API" is a course offered by Claude Academy for people building on Claude Platform, Anthropic's offering for putting Claude into products. As the title states, its subject is tool use through the Messages API. The course is made up of 9 lessons and 1 quiz. It is listed under "Learn more" on the Claude Platform page, separately from the three "Start here" courses.